"Cross-check information" and "avoid contractual commitments" are a pair of guardrails for a Claude customer service agent. Cross-checking means verifying that the agent's responses align with your company's policies and with known facts. Avoiding contractual commitments means ensuring that the agent makes no promise and enters no agreement that it isn't authorized to make. Both keep the agent's words within what the company stands behind, and Anthropic lists them among the additional steps for strengthening chatbot guardrails.